Searching for a flight or hotel, comparing the options and completing the booking can all take place within one conversation in Claude, according to the marketplace listing of a business travel plugin. After the reservation is made, the same plugin "handles the changes when plans shift," in the listing's words. The plugin making this claim is Otto Travel.